Mariam covers utilities at a brokerage and spends part of each morning moving bond prices and curve data from one screen into the conversation where she drafts her analysis with Claude. She wants the market data to be available inside that conversation instead.

The LSEG plugin, listed in the Claude plugin marketplace, is made for this. According to its listing, it gives financial professionals direct access to LSEG's market data and analytics from within Claude. With it she can price bonds, analyze yield curves, evaluate FX carry trades, value options and build macro dashboards, all using LSEG financial data and analytics. The marketplace page offers an "Add to Claude" link, and the plugin is designed for people with active LSEG data entitlements.